Classmethod, a Japanese cloud integrator, saw two time reductions after putting Claude Code into its development work. Anthropic's customer story reports that development time for specific coding tasks fell by up to 90%, and that time spent reviewing code decreased by up to 80%. Both numbers are stated as maximums, and the 90% figure applies to specific coding tasks.